**Our gateway flattens `system` into one string before sending to api.anthropic.com, and Claude Code's system prompt seems to vanish. How is that possible?**

The flattening causes it. Claude Code's `system` array begins with an attribution block carrying the client name, version, and a fingerprint derived from the conversation. When you join the entries, the merged text starts with the attribution header, and `api.anthropic.com` then regards the whole merged block as attribution. It drops all of it, including the rest of the system prompt that you folded in.

Fix this by leaving `system` as an array and keeping the attribution block in an entry of its own, in first position. Should the gateway have to reshape system content, set `CLAUDE_CODE_ATTRIBUTION_HEADER=0` so the Claude Code CLI omits the block.